**Worked example: reading a complete `plugin.json`**

A Claude Code plugin is described by a manifest, the file `.claude-plugin/plugin.json`. The plugin-structure skill, part of the plugin-dev plugin in anthropics/claude-plugins-official, includes a manifest reference with a "Complete Plugin" sample that shows a full configuration with all features. The plugin it describes, "enterprise-devops", is invented, and its addresses are placeholders.

```json
{
  "name": "enterprise-devops",
  "version": "2.3.1",
  "description": "Comprehensive DevOps automation for enterprise CI/CD pipelines",
  "author": {
    "name": "DevOps Team",
    "email": "devops@company.com",
    "url": "https://company.com/devops"
  },
  "homepage": "https://docs.company.com/plugins/devops",
  "repository": {
    "type": "git",
    "url": "https://github.com/company/devops-plugin.git"
  },
  "license": "Apache-2.0",
  "keywords": [
    "devops",
    "ci-cd",
    "automation",
    "kubernetes",
    "docker",
    "deployment"
  ],
  "commands": [
    "./commands",
    "./admin-commands"
  ],
  "agents": "./specialized-agents",
  "hooks": "./config/hooks.json",
  "mcpServers": "./.mcp.json"
}
```

The first eight fields identify and describe the plugin. Two of them are objects: `author` carries `name`, `email` and `url`, while `repository` pairs a `type` of `git` with a `url`.

The last four fields are component paths, which tell Claude Code where to find parts of the plugin. Here `commands` is an array of two directories, `agents` is one string, and `hooks` and `mcpServers` each point to a JSON file. Every one of these paths is relative and begins with `./`.

Declaring `"license": "Apache-2.0"` covers only the manifest. For a plugin that will be distributed, the reference also advises placing a LICENSE file in the plugin root and shipping a README that explains installation and usage.